A path such as `/formatting_standards.md` is how you point to one piece of what an agent retains between Claude Managed Agents sessions. Through the API or the Claude Console you can read the document at that path and change it yourself, whether to tune its wording, bring content in or take content out. Each such text document is called a memory, and the workspace-scoped collection of them, optimized for Claude, is a memory store (currently in beta).